The thinking display is one of several Claude API levers for silence before the first visible output. The others are streaming, a status line, a spoken holding phrase, and doing no thinking up front. As a group they change how long the wait feels more than how long it is. One caution applies to display settings in particular: a display setting can delay the first text instead of bringing it forward.